# Marketplace failures in Claude Code that the owner has to fix

A Claude Code marketplace is a catalog of plugins described by a `marketplace.json` file. Some errors trace back to what the owner published, so the remedy depends on whether you control that file.

**A missing catalog file.** `Marketplace file not found at <path>/.claude-plugin/marketplace.json` tells you that the clone or download happened and the file was absent from the expected path. The add command prefixes it with `Failed to add marketplace:`. Since the default location is `.claude-plugin/marketplace.json` at the repository root, an owner places the file there and re-adds the marketplace. Everyone else asks the owner for the exact source they publish.

**A reserved name.** Names such as `constructor`, `toString` and `valueOf` are members of every JavaScript object, and Claude Code reserves them. A marketplace whose `name` field is one of these is refused, with nothing registered, under the message `Cannot add marketplace "<name>": Claude Code reserves this name and cannot register a marketplace under it`. Versions before v2.1.296 failed with an internal error in its place. The owner changes `name` in `marketplace.json`, and the marketplace is then added again. This failure can also occur without a typed command: if a settings file declares the marketplace under `extraKnownMarketplaces`, the add attempted at startup fails identically, and the message appears on the **Errors** tab in `/plugin`, the panel's list of load failures.

**A broken plugin entry.** A plugin clone that ends in `The retry over SSH failed too` needs local checks as well, covering the repository, your credentials and whether the machine can reach `github.com`. If the repository or `ref` in the plugin's marketplace entry doesn't exist, ask the owner to correct the entry, refresh the catalog, and rerun `claude plugin install` in your shell.